**Is Claude Managed Agents covered by ZDR? Any exceptions?**

It is not currently eligible for Zero Data Retention (ZDR), with one exception. The reason is architectural: Claude Managed Agents, which is in beta, runs stateful sessions that hold conversation history, sandbox state and outputs on the server side, and transcripts stay until you delete them. The exception is self-hosted Claude Managed Agents under Legacy ZDR. Self-hosted Claude Managed Agents means the whole Managed Agents service runs on your own infrastructure, so you are the one storing that data. Note the wording: the exception names the self-hosted service, which is a separate option from a self-hosted sandbox.